**How can I peek at what the Anthropic Go SDK tool runner is doing: latest reply, history, number of loops, whether it's done?**

The runner created by `client.Beta.Messages.NewToolRunner` has a method for each. `LastMessage()` returns the most recent assistant message, `Messages()` returns the full conversation history, `IterationCount()` gives the iteration count, and `IsCompleted()` reports whether the run has completed.

```go
lastMsg := runner.LastMessage()
messages := runner.Messages()
count := runner.IterationCount()

if runner.IsCompleted() {
	// ...
}
```

`Messages()` hands back a copy, so appending to that slice does not add anything to the conversation. To add a message, call `runner.AppendMessages(...)` or append to `runner.Params.Messages`.